**A `SKILL.md` at the root of a Claude Code plugin**

A `SKILL.md` placed at the plugin root loads as one skill in Claude Code under two conditions: the plugin has no `skills/` directory, and its manifest has no `skills` key. Such a file should set `name` in its frontmatter. Without that field, installing the plugin from a marketplace names the skill after the cache directory it lands in, and the plugin's own name is not used.